**Which rate limit governs Skills calls in an agent project?**

*My pipeline manages skills and files that our Claude Managed Agents use. The 300/600/60 RPM numbers mention agents, sessions, vaults and environments, but not these.*

Those numbers don't apply to them. The Claude API's Files and Skills endpoints use the standard tier-based rate limits, not the per-organization request-per-minute (RPM) limits set for Claude Managed Agents. That holds even when the files or skills are meant for an agent, so look at your tier's standard limits when sizing that part of the pipeline.

The two groups differ in another way too. Managed Agents is in beta and its endpoints require an `anthropic-beta` header, whereas the Files and Skills APIs are out of beta and need no beta header.